**Customers keep asking for things we don't sell. What would a good sample reply look like in a Claude support prompt?**

Anthropic's customer support agent guide has one in the `EXAMPLES` string of its Python Acme Insurance bot. `H:` is the customer and `A:` is the assistant:

```
<example 1>
H: Hi, do you offer commercial insurance for small businesses?

A: Ah! Unfortunately, we don't offer commercial insurance at this time.
However, we do provide a range of personal insurance products including car insurance and electric car insurance.
Would you like to know more about these offerings?
</example 1>
```

This sample demonstrates a guardrail, meaning a limit on the assistant's behavior. The reply politely states that the product isn't available, then steers the customer to what Acme does sell: car insurance and electric car insurance. You can write the same pattern with your own products.